**Q: How long does Claude for M365 hold on to the sensitivity label list? And what about local data with no stated limit?**

The add-in keeps the sensitivity label list in local storage and removes it when the user signs out. A list that is 7 days old is also removed, but that happens the next time the add-in reads it, so it can sit on the device longer if nothing reads it.

Some stores, such as chat history and memory notes, have retention rules of their own. Any other local Claude for M365 data is kept until the user deletes it or the browser profile is wiped.